A scheduling app for dental offices currently totals each office's Claude usage in a spreadsheet and re-invoices it monthly. The developer wants offices to pay for that usage through their own Claude organizations. Linked billing, in beta on the Claude API, fits: a customer approves the app once, creating a connection between their organization and a user profile, the developer's record for that customer.

Linking takes three steps:

1. The back end creates the user profile once and stores its ID.
2. When the customer clicks the link button, the back end sends a pushed authorization request to `auth.claude.com` and redirects the browser to the approval page.
3. After approval, the browser returns with a code. The back end checks the callback's `state` and `iss`, exchanges the code for a connection ID and OAuth tokens, and stores them.